**Two questions about the MCP Infrastructure Working Group: who approves new members, and can the group take on new areas if everyone in it agrees?**

Approval of Members in the Model Context Protocol (MCP) Infrastructure Working Group rests with Infrastructure WG Member sponsors. Access is managed in the GitHub repository `modelcontextprotocol/access`, at https://github.com/modelcontextprotocol/access. On your second question, agreement inside the group isn't enough. Expanding the Infrastructure WG's scope requires approval from the Core Maintainers. Group consensus decides infrastructure and automation design only where that design falls within the scope the group already has, so a new area of work has to go to the Core Maintainers.